A small landscaping company owner wants to start selling to public agencies. She already uses Claude to draft proposals, and she wonders whether she can look up what governments buy, who won past work and which companies compete for it, all from the same place she writes.

GovTribe answers that need. It is listed in the Claude marketplace with the description "Search government procurement & spending data." Procurement here means the purchasing that government bodies do through contracts. The listing says that GovTribe lets users search government contracts, awards and vendors directly from Claude, so the research and the drafting can sit in one workflow.

To set it up, she opens the GovTribe page at claude.com/marketplace/plugins/govtribe and selects the "Add to Claude" button, which opens in a new tab.